An Owner at a consulting firm gave the office manager access to the billing area through a tailored set of permissions. He is used to features needing a company-wide switch before anyone can use them, so he goes looking for one that activates the billing access, and he can't find it.

There is nothing to find. On Claude Enterprise plans, the precedence chain of platform overrides, organization setting, custom role and user setting applies to capabilities such as chat or web search. Admin permissions, which open administrative areas like billing, identity or privacy, sit outside that chain. They aren't gated by an organization-level toggle or by a member's own settings. If the office manager's role is set to "Custom" and one of her custom roles grants the admin permission, she has that access, with no further switch to turn on.